A DevOps engineer's spending display shows "$null" even though the percentage next to it is fine. He runs Claude Code behind a Claude apps gateway with spend limits, and his status line script assumes that every field exists once `rate_limits.spend_limit` appears in the stdin JSON. The script receives the percentage before `used_usd`, `limit_usd`, and `period`, so it should treat those three as optional and read each with a fallback:

```bash
input=$(cat)
USED=$(echo "$input" | jq -r '.rate_limits.spend_limit.used_usd // empty')
[ -n "$USED" ] && echo "spent: \$$USED"
```

If the fields never arrive, he should check versions. They require v2.1.284 or later on both Claude Code and the gateway. Before Claude Code v2.1.295, they also stayed absent if `CLAUDE_CODE_DISABLE_NONESSENTIAL_TRAFFIC` was set, because it turned off the request that fetches them.